Each month a school-lunch coordinator's agent saves a menu spreadsheet from a caterer's site and then posts it to the school's own page. The second step needs to know where the file sits on disk.

In Claude's browser use tool (`browser_toolset_20260801`), the `download_completed` entry in `state_changes` has an optional `path` field for that. Send it only when another tool in the same environment, such as `file_upload` or the bash tool, can read the file at that location. Here `file_upload` can, so the application includes it:

```json
{
  "type": "download_completed",
  "download_id": "dl-1",
  "url": "https://example.com/menus/march.csv",
  "path": "/home/user/downloads/march.csv"
}
```

Had the browser saved the file somewhere none of those tools can reach, the application would leave `path` out. The `download_id` it assigned is then the only identifier the download has.